At 3 a.m. an alert fired for a food delivery app, and the on-call engineer slept through it. The ticket filed the next morning sat in the backlog, and the post-mortem actions never reached the code because another incident started first. This is traditional reactive maintenance, where everything waits on a person.

Stage 6: Maintain, in Claude Academy's AI-native SDLC playbook, removes that wait. A trigger invokes Claude with no person in the path. The trigger can be a ticket, a channel message, a schedule, or a control-band breach, meaning a metric leaving the range around its normal level. Claude diagnoses the problem, acts only through gated routes, and writes what it finds as intent.md, a structured document that then passes through the playbook's earlier stages. The engineer still triages and reviews that work, but no longer has to start it.